**Making Bedrock refuse models that store data**

A 3D-printing bureau's quoting product has a wiki page listing "safe" models, and nobody trusts it to stay current. The team would prefer that the platform itself reject a wrong choice.

On an AWS account that has zero data retention (ZDR), setting the retention mode to `none` makes Amazon Bedrock block any model that would store requests or responses. Because that can cut off a model in use, the models are checked before the change, in each AWS region used. On the `bedrock-runtime` endpoint, note the current mode and then set the new one:

```bash
aws bedrock get-account-data-retention --region us-east-1
aws bedrock put-account-data-retention --mode none --region us-east-1
```

Two cases call for the Anthropic account team. If the account or project serves Claude Fable, don't change the mode, since `none` can block it. If the account or a project was set up for Enterprise Frontier Safeguards, ask before changing anything.